A Rust developer who wants to write a Model Context Protocol (MCP) server needs server-side building blocks, procedural macros for defining tools, and a way to exchange messages over standard input and output. One crate covers all three: `rmcp`, the MCP SDK for Rust. In the MCP weather tutorial, the server written with this crate offers two tools, `get_alerts` and `get_forecast`, and connects to Claude for Desktop as its host.